A continuous-improvement coordinator knows that something in a group of five grinders is dragging output down, but an averaged score for the group does not show which one. The Claude for Manufacturing daily-production-report skill addresses this under grain, the level at which OEE (availability × performance × quality) is calculated. It tells Claude to compute per asset or per line and to state which. Its reason matches the coordinator's problem: an OEE averaged across a cell of five machines hides the one machine causing the trouble, which is usually the entire point of looking. The skill also has Claude use the plant's own word for the grouping, whether cell, line or work center, taken from the `## Plant context` block.